# Post-incident review: the dashboard stayed green

This fictional review concerns a workspace on Claude Platform that used a customer-owned Amazon S3 bucket with Enterprise Frontier Safeguards (EFS), a beta feature.

**What the team saw.** An engineer suspected a problem after an infrastructure change and opened the Data retention page of the Claude Console (https://platform.claude.com/data-controls/retention). With **Organization** selected at the top, the **Storage destinations** list showed the bucket as **Active**. The Admin API agreed, returning `healthy` as `true`. The engineer closed the ticket, although the bucket had already stopped working.

**Why both views were wrong.** The `healthy` field records whether the latest check passed, and `last_checked_at` records when that check ran. They are written at three moments: when the bucket is activated, when it passes the check that Anthropic runs before attaching it as `safeguards_storage`, and, on Claude Platform, when the daily check reaches a result. That day's check had been inconclusive. An inconclusive check changes neither the status nor the last-checked time, so the Console label and the `true` value both described an earlier, successful check.

**What would have caught it.** The workspace was sending requests throughout, and nobody looked inside the bucket. An absence of new objects under `slab/` or `safeguards-data/slab/` during that traffic was the available sign of failure.

**Actions.**

1. Watch those two prefixes for new objects whenever requests are being sent.
2. Read `last_checked_at` alongside `healthy`, so that an old result is recognized as old.
3. Stop closing storage tickets on the strength of the Console status or the two API fields alone.